**Bring your own client or Auto-register: how to choose**

**Bring your own client** is the right **OAuth** setting for a Claude Desktop managed MCP server when the identity provider's documentation tells you to create an OAuth app, client, or integration and copy its client ID. The client secret is needed as well only when that client comes with one and the provider offers no public or PKCE-only client type. In all other OAuth cases, the administrator starts with **Auto-register (dynamic client registration)**.